Code that counts threads against the 25-child-thread limit in a Claude Managed Agents (beta) session should skip one kind of entry, because it is exempt. Look in the thread list for a `parent_thread_id` that points to the primary thread together with an `agent` of `{"type": "advisor", "model": ...}`, where `model` is the one configured for consultations. An entry with those values is an advisor thread. Amazon Bedrock has no advisor models.